Tool definitions and system prompts never arrive at a Claude Enterprise organization's AI security server, so a rule that tries to match on them has nothing to read. A rule aimed at saved preferences, selected code, project instructions or project documents is unreliable too, since material supplied outside a message might skip inspection. What the server does rule on are the inference requests that drive a user's conversation or session, which Inference hooks call governed requests.